`tipsFile` is the field of Claude Code's `spinnerTipsOverride` that loads custom spinner tips from disk. Its value is an absolute or `~/` path to a local JSON file of up to 256 KB, containing either an array of tip entries or an object with a `tips` array. Claude Code reads it once per process, so edits load at the next start. Server-managed settings can't set it: deploy inline `tips` there, or place the path in an on-disk `managed-settings.json`. It needs v2.1.247 or later and isn't honored from project or local settings.

```json
{
  "spinnerTipsOverride": { "tipsFile": "~/team-tips.json" }
}
```